**Q: Reviewing a PR that swaps Claude Opus 4.6 for Claude Opus 5.6 in our Go service. Which token-based numbers in the config deserve a second look?**

Three of them need more headroom, because the Claude Opus 5.6 tokenizer can count up to about 35 percent more tokens for identical text than Claude Opus 4.6, 4.5 or 4.1 did:

- The output limit, `max_tokens`. The Go and C# SDKs call it `MaxTokens`, and the Java and PHP SDKs call it `maxTokens`.
- Compaction triggers, if the service uses compaction (beta).
- Cost estimates.

Also ask the author whether the service guesses token counts on the client side. If it does, compare those guesses with the results of token counting, since an estimate calibrated on the older model can come out low.